**Reading the organization's audit log**

*Is there an org-wide audit log on Claude Platform on AWS? I need to know what permission reads it. My first call to the activities endpoint just errored.*

Yes, it is the Activity Feed of the Compliance API. The feed is the organization-wide audit log, and it includes access transparency events. You read it with `GET /v1/compliance/activities`, which the IAM action `aws-external-anthropic:ListComplianceActivities` authorizes.

IAM permission alone is not sufficient. The route returns an error until the Compliance API has been set up for your organization, so check that setup if the action is already granted. Confirm too that the statement uses `Resource: "*"`, since the action is account-scoped.